**The two components of CREparser Deal Review, compared**

The Claude marketplace listing for the CREparser Deal Review plugin shows two items under "What's included". Their names are Creparser Deals and deal-review, and they are described in different terms.

| Component | How the listing describes it |
|---|---|
| Creparser Deals | Connects to mcp.creparser.com |
| deal-review | Reviews commercial real estate deal documents with the cre_* tools |

Creparser Deals is identified by its connection. The address it reaches is mcp.creparser.com.

By contrast, deal-review is identified by the work it does. Using the cre_* tools, whose names start with `cre_`, it handles tasks that include the following:

- It abstracts leases and loan agreements, which means drawing their main terms into a summary.
- It reviews rent rolls, the lists of tenants and rents at a property, and ties them out against leases, which means reconciling the two.
- It checks T12s, the operating statements that cover a property's trailing twelve months.

The first of these tasks bears on a similarly named product. Because lease abstraction comes with CREparser Deal Review, the listing says that CREparser Lease Abstraction is not needed alongside it. Leases appear twice in the work of deal-review: once as documents to be abstracted, and once as the reference against which a rent roll is tied out.